Every time Leila, a game developer, asks Claude to start a helper session for running tests, she adds a sentence saying which model it should use. When she forgets, she worries the helper is on the wrong one.

She can record the choice in the role itself. Claude Code's agent teams let a lead session spawn teammates, separate Claude Code instances, from a subagent definition, which is a reusable role such as a test-runner. When her spawn prompt doesn't name a model, Claude Code uses the definition's `model` field for that teammate. This holds in either display mode, in-process or split-pane.

Leila sets `model` in her test-runner definition, names that definition when asking for the teammate, and leaves the model out of the prompt. Agent teams are experimental and need `CLAUDE_CODE_EXPERIMENTAL_AGENT_TEAMS=1` in `settings.json` or the environment.